An analyst at a freight brokerage is building a research bot that searches for port news, reads articles and crunches shipping figures. His team avoids anything that requires a beta header, so he planned to host his own scraper and sandbox.

Several Claude API server tools, meaning tools that run on Anthropic's infrastructure, need no beta header at all:

- Web search: `web_search_20260318`, `web_search_20260209`, `web_search_20250305`
- Web fetch: `web_fetch_20260318`, `web_fetch_20260309`, `web_fetch_20260209`, `web_fetch_20250910`
- Code execution: `code_execution_20260521`, `code_execution_20260120`, `code_execution_20250825`
- Tool search: `tool_search_tool_regex_20251119`, `tool_search_tool_bm25_20251119`

He picks one of these strings as the `type` of an entry in the request's `tools` array and sends the request without a tool-specific header. Supported models differ by tool and by tool version, so he confirms that his chosen model works with each version.